**Client first, proxy second: bringing down a Docker Compose MCP tunnel**

Shutting down a Claude Enterprise MCP tunnel stack follows a fixed order, with the tunnel client stopping before the proxy. Each container's stop time outlasts the timeout in its own config. The client has 70s against a `drain_timeout` of 60s in the reference config, and the proxy has 35s against a `shutdown_timeout` of 30s. Those stop times are `stop_grace_period` values. The order, and the client restarting with the proxy, come from the client's `depends_on` entry, `mcp-proxy: {condition: service_started, restart: true}`. Both services carry the policy `restart: unless-stopped`.